A freelance translator spends her afternoons away from her desk, and a friend once told her about a way to text Claude from a phone and have it do the job on the computer back home. She goes looking for the setting to switch it on.

The feature her friend described was Dispatch, a limited beta associated with Claude Cowork. It has been retired, so it isn't an option for her afternoon workflow, and she shouldn't plan her translation jobs around it.

Her next step is the Claude support article "What happened to Dispatch in Claude Cowork" at https://support.claude.com/en/articles/13947068. It covers where to work now that Dispatch is retired. Her friend, who actually used the feature, will also find there how to keep his Dispatch memory and chats.